**Decision guide: moving material into and out of a Claude Managed Agents session**

A Managed Agents session runs an agent in a container. The right call depends on the direction of travel and the kind of material.

**Input that lives in GitHub: mount the repository.** A `github_repository` resource is cloned into the container before the agent begins. In the Python SDK:

```python
session = client.beta.sessions.create(
    agent=agent.id,
    environment_id=env_id,
    vault_ids=[vault_id],  # holds the GitHub MCP OAuth credential
    resources=[{
        "type": "github_repository",
        "url": "https://github.com/owner/repo",
        "authorization_token": os.environ["GITHUB_TOKEN"],
        "checkout": {"type": "branch", "name": "main"},
    }],
)
```

**Input that is a standalone file: upload it.** A file intended as a session resource goes through the Files API, either as `POST /v1/files` or, in the TypeScript SDK, as `client.beta.files.upload({ file })`.

**Output whose file ID is unknown: list by session.** Agents write deliverables to `/mnt/session/outputs/`. The List operation finds them when given the session's `scope_id` filter and the Managed Agents beta. In TypeScript:

```ts
await client.beta.files.list({ scope_id, betas: ["managed-agents-2026-04-01"] });
```

The REST equivalent is `GET /v1/files?scope_id=...`.

**Output whose file ID is known: download it.** `GET /v1/files/{id}/content` delivers the file's bytes. The TypeScript call `client.beta.files.download(id)` hands back a `Response`.

**An account-wide inventory: omit the filter.** `GET /v1/files` without `scope_id` returns every file uploaded to the account. That suits a general overview of uploads, but it does not answer what a particular session produced.